When a household's portfolio has trailed its benchmark, the prep document built by the `/pre-meeting` skill puts an honest explanation ahead of all other talking points. If the portfolio did not trail, nothing of the kind is written. The Claude for Financial Advisors pre-meeting template names this conditional entry Underperformance and places it at the top of section 7, Talking Points & Anticipated Questions.